**Q: Zoom Meeting SDK size, per platform?**

The SDK Size Optimization guide in the Zoom plugin (`partner-built/zoom-plugin` in Anthropic's knowledge-work-plugins GitHub repository) gives approximate figures for the Zoom Meeting SDK. On iOS, a universal build containing all architectures is about 107 MB. On Android, the size depends on which CPU architectures are included:

- `arm64-v8a` plus `armeabi-v7a`: about 97-108 MB
- `arm64-v8a` only: about 71 MB
- `armeabi-v7a` only: about 47 MB

The two-architecture Android build is therefore in roughly the same range as the universal iOS build, while either single-architecture Android build is smaller.